"I have the numbers, but I don't know how to draw them," says a regional sales director holding weekly bookings and a list of twenty account managers' totals.

She can leave the chart type out of her `/create-viz` request. That skill, part of Anthropic's Data Analyst plugin, tells Claude to recommend a chart based on the data and the question whenever the user has not specified one, and to explain the recommendation briefly.

Its guide covers her cases. A trend over time, such as weekly bookings, pairs with a line chart. A comparison across categories pairs with a bar chart, turned horizontal if there are many categories, which fits her twenty managers. If she asks who leads and who trails, the question is a ranking, and the guide pairs a ranking with a horizontal bar chart.